Five trials on each of 100 test cases adds up to 500 runs, the figure Anthropic uses to show why an engineer's laptop suits a demo but not a full agent evaluation. Running a few hundred trials in sequence takes too long, keeping state between errors is difficult, and other people cannot reproduce the outcome. A score from an environment other than the one deployed also carries less meaning. "Don't let infrastructure slow down your agent build," published December 14, 2026, attributes these problems to the lack of a shared agent runtime.